**Q: A teammate found a Terraform provider for Claude with a name close to Anthropic's. It looks fine at a glance. Does it matter which one we install?**

It matters a lot. The only official Anthropic Terraform provider is `anthropics/anthropic`, currently in beta. A Terraform provider runs with the credentials of the user who runs it, so installing a look-alike means handing your credentials to code that Anthropic didn't publish. Check the `source` string character by character, including the "s" in the namespace `anthropics`:

```hcl
terraform {
  required_providers {
    anthropic = {
      source  = "anthropics/anthropic"
      version = "~> 0.3.0"
    }
  }
}
```

If your teammate's provider has any other source address, don't accept it. Replace the example version with the newest minor version on the Terraform Registry.